Getting current information from the web into a Claude conversation, such as details on a company you hope to join, depends on which version of Claude you are using. With the new Claude experience there is nothing to switch on, because no toggle is shown and Claude runs a search whenever it would help. Outside the new experience, make sure the Web Search setting is enabled, since that is what allows Claude to search.